A public project in Claude is a classic project shared with your whole organization on a Team or Enterprise plan, where admins have public projects enabled. Any other member can find it by browsing or searching the Organization tab in the Projects section, and can use it to start a chat. Public status does not extend to conversations: your chats inside the project remain private and inaccessible to other members unless you manually share them.